**Three choices, two choices, one choice**

The number of fallback targets shrinks as you move down the Opus versions on Claude Platform. If `claude-opus-4-8` is the only model allowed to take over a refused request, the requested model was Claude Opus 5. Add `claude-opus-5` and you have the set for Claude Opus 5.5. Add `claude-opus-5-5` on top of those two and the result is the permitted fallback list for Claude Opus 5.6. These limits bind `fallbacks` entries and credit-redeeming retries.